A garden center owner has a list of small chores before a holiday weekend: change the opening times that people see in search, answer a few customer reviews, announce a sale, and fix a product page for the seed kits he sells on Amazon.

Those chores fall within the changes listed for the Windsor.ai plugin for Claude. In Google Business Profile, it can publish posts, reply to reviews, and update hours and listing details. Its listing also names changes to Amazon Seller Central listings, along with Klaviyo flows, Salesforce records, and GoHighLevel contacts and invoices.

He would ask in chat for the new hours, the review replies and the sale post in Google Business Profile, then for the edit to the Seller Central listing. Windsor.ai's listing says nothing runs until he confirms each change when Claude asks.